**Claude for PowerPoint: questions from new users**

**I already connected Notion in Claude.ai. Is it available in PowerPoint too?**
Yes. Any connectors that you have set up in Claude.ai carry over to the Claude for PowerPoint add-in.

**What is a connector?**
It is an integration between Claude and another tool. Google Drive, Notion and Confluence are examples. Connectors are one of the ways in which Claude for PowerPoint gets context from outside the presentation.

**Are connectors limited to reading?**
No. They let Claude both read from those platforms and write to them directly.

**Someone sent me a deck for a meeting. Can the add-in help with a presentation that I did not build?**
It can. Put targeted questions to Claude, and it will search the deck's content and reply with a direct answer. A question may concern a single slide, as in "What data sources are cited on slide 7?" It may also cover the whole presentation, as in "Does this deck address regulatory risk?"

**What should I do if the content is sensitive or regulated?**
Follow your organization's data handling policies when working with such content in Claude for PowerPoint. Keep those policies in mind both for the deck that you ask Claude to read and for material that comes in from a tool such as Google Drive or Confluence.